A text-adventure game posts the full story so far to the Messages API on every move. Late in a session, uploads are large and the first word of the reply takes noticeably longer.

Message threads, released in beta on November 2, 2026 with the `message-threads-2026-08-12` beta header, targeted this pattern. The API kept the conversation on the server, so each later request sent only the new messages. Long conversations and agent loops got smaller requests and a lower time to first token, the delay before output begins.

Threads were short-lived. One expired 5 minutes after its last request and was deleted no more than 1 hour after its last use. A player who pauses for longer than 5 minutes returns to an expired thread, so the game still needs its own saved story. Availability covered the Claude API, Claude Platform on AWS, Claude Models on Google Cloud (Anthropic managed), and Claude in Microsoft Foundry.